**`alwaysLoad`, `MCP_CONNECTION_NONBLOCKING` and `MCP_CONNECT_TIMEOUT_MS`**

These three settings govern the session startup wait in a Claude Code self-hosted environment (cloud sessions on your own runner; public beta, Team and Enterprise plans). `alwaysLoad: true` in an HTTP or SSE MCP server's entry makes the session wait for that server before the tool list is first taken. `MCP_CONNECTION_NONBLOCKING=0` in the runner's environment extends the wait to all servers. `MCP_CONNECT_TIMEOUT_MS` changes the default limit of 5 seconds. Without either trigger, HTTP and SSE servers connect in the background. Time spent waiting makes the session slower to initialize.